**New admin here. Do I have to type our office and server IPs into the Claude allowlist one at a time?**

No, you can enter several at once. IP allowlisting (in beta) limits covered requests to the addresses your organization lists, and its input accepts comma-separated values. In the Claude Console, used by Claude Platform organizations, click **Add entry**. In claude.ai, used by Claude Enterprise organizations, the button reads **Add IP range**. Type one address or range, or several with commas between them, for example:

```
203.0.113.5, 2001:db8::/32
```

Press Enter to add them. Finish by clicking **Save** and confirming.